Each time a fragment of Claude's reply arrives, a Java quiz generator for teachers tries to parse it into a `Quiz` object, and the half-finished JSON keeps breaking the parser. The developer has started gluing strings together by hand.

Structured outputs, which make Claude's response follow a JSON schema, work with streaming in the Claude Java SDK. The condition is that the full response must be accumulated before the JSON is deserialized, since it arrives spread across stream events.

The SDK supplies `MessageAccumulator` to collect the JSON strings from the stream, which replaces the manual concatenation. Once accumulation is complete, call `MessageAccumulator.message(Class<T>)` with `Quiz.class`. That call converts the accumulated `Message` into a `StructuredMessage`, which automatically deserializes the JSON into the `Quiz` class.